**Q: So I've been co-writing a proposal with the doc-coauthoring skill in the claude.ai web interface, no sub-agents there. How am I supposed to do the reader test?**

You run it by hand. Without sub-agents, Anthropic's doc-coauthoring skill (anthropics/skills repository) has the user carry out Reader Testing manually. Claude generates 5-10 questions that readers would realistically ask, then gives you three instructions:

1. Open a fresh Claude conversation at https://claude.ai.
2. Paste or share the document content. If you use a shared doc platform with connectors enabled, provide the link.
3. Ask that fresh Claude, which the skill calls Reader Claude, the generated questions.

The point is to check whether Reader Claude answers correctly or misinterprets anything.